After finishing the sign-in flow for a hosted event calendar, a conference app developer holds an OAuth access token and is unsure where it belongs in the request to Claude. The calendar is a remote Model Context Protocol (MCP) server that requires authentication.

With the MCP connector, a beta Messages API feature that reaches remote MCP servers without a separate client, the token goes inside the server definition. Put it in `authorization_token`, beside `type`, `url` and `name`:

```json
{
  "mcp_servers": [
    {
      "type": "url",
      "url": "https://example-server.modelcontextprotocol.io/sse",
      "name": "authenticated-server",
      "authorization_token": "YOUR_ACCESS_TOKEN_HERE"
    }
  ]
}
```

The request also needs an `mcp_toolset` entry in `tools` whose `mcp_server_name` is `authenticated-server`. The app completes the OAuth flow before calling the API and refreshes the token as needed. The Authorization section of the MCP specification explains that flow in detail.